**Porting a conversation to beta: what happens to my system entries?**

*We're moving part of our C# code over to the SDK's beta path. Our message history includes `SystemMessageParam` items for instructions added partway through. I assumed those stay the same type. Do they?*

They change type. On the beta path of the Anthropic C# SDK, a mid-conversation system message is a `BetaSystemMessageParam`, used in place of `SystemMessageParam`. A mid-conversation system message is an instruction for Claude that you add as an entry in `Messages`, right after a user message, as the last entry or followed by an assistant turn, while the top-level `System` value stays as it was. Swap in `BetaSystemMessageParam` for the code you move to beta, and keep `SystemMessageParam` in the code that still calls `client.Messages.Create` on the non-beta path.